**Q: How many tools does the Brevo plugin give Claude, and what ground do they cover?**

The Brevo listing in the Claude marketplace shows 21 tools. They cover the account, senders, contacts, attributes, lists, segments, email campaigns, A/B test analytics, SMS campaigns and templates. Grouped by area, two are account-level (account and senders), eight concern contacts and audience, three handle email campaigns, one returns A/B test results, three handle SMS campaigns and four handle templates. Going by the verbs in their names, 17 are "get" tools, three are "create" tools, and one, `templates_send_test_template`, is a "send" tool.